**Q: I went looking for a standalone grader API and came up empty. Where is rubric-based grading supported?**

Look under the Managed Agents API, which is the API that supports outcomes. It is listed with Beta status and "All models" support. You don't call the grader yourself. When you define an outcome in a Claude Managed Agents session, the harness automatically provisions a grader that evaluates the agent's artifact against your rubric. You start it with an event like this:

```json
{
  "type": "user.define_outcome",
  "description": "Build a DCF model for Costco in .xlsx",
  "rubric": { "type": "file", "file_id": "file_01..." },
  "max_iterations": 5
}
```

Because the feature is in beta, the `managed-agents-2026-04-01` header is required.